A code-review bot should be able to call the Claude API from any repository belonging to its company. The developer enters the shared opening of the identity strings, `repo:acme-corp/`, into the access rule, and no token matches.

The rule belongs to Workload Identity Federation (WIF), which exchanges a JWT for an Anthropic access token, and the field is the `subject_prefix` matcher. Its name suggests otherwise, but by default it is an exact match against the JWT `sub` claim. As written, it accepts only a token whose entire `sub` equals `repo:acme-corp/`.

A trailing `*` turns it into a prefix match, where `sub` must start with the characters before the `*`. The working value is:

```text
repo:acme-corp/*
```

Matching is case-sensitive, so a `sub` beginning with `repo:Acme-Corp/` does not satisfy this value. To admit a single workload, the developer would give its full `sub` and leave off the `*`.